**Choosing between a split by charge and a split by token kind**

Two different questions about Claude spend call for two different groupings. If you want web search, code execution, and session usage set apart from tokens, use `group_by[]=cost_type`, which gives separate rows for `web_search`, `code_execution`, `session_usage`, and `tokens`. If you want to look inside the token cost itself, use `group_by[]=token_type`, which divides that portion alone into a row per token type. Both dimensions are exclusive to `GET /v1/organizations/analytics/cost` in the Usage and Cost Analytics API (beta).